**Can anyone attest to this manual control?**

A security control that needs a human check may lack an attestation for two different reasons, and the Claude Compliance API separates them in the `status` field returned by `GET /v1/compliance/organizations/{organization_id}/security_posture`. If no one in the organization is able to attest to the manual control, its status is `attestation_not_enabled`. If attesting is possible yet no attestation is currently in effect, its status is `not_attested`.